Not every tool result in a Python Agent SDK stream should become a todo on a progress display. A result may have no waiting `TaskCreate` call, it may be flagged as an error through `block.is_error`, or its structured output may be absent or lack a task ID. A tracker ignores all of these. Only a successful `TaskCreate` result with an ID is recorded, and it starts as `"pending"`. The guard against missing output is one expression over the message's `tool_use_result`, placed in the tracker's own `handle_tool_result` method:

```python
task = (tool_use_result or {}).get("task") or {}
if not task.get("id"):
    return
```